**My impression is that Alice Fong at Anthropic splits her finance work between two Claude products, one for documents and one for spreadsheets. Is that right?**

That matches her account. In her May 2026 article for Anthropic, Fong, a member of the corporate finance and strategy team, says she uses Claude Cowork and Claude for Excel in parallel. Claude Cowork helps her with writing and synthesizing information in a document or deck, such as the quarterly board deck or the monthly financial review. Claude for Excel is what she uses to edit with Claude directly in the financial model. The split follows the material: prose and slides go to Claude Cowork, while changes inside the model happen in Claude for Excel.